Scientists, and people interested in teams that combine humans and agents, each have a course in Claude Academy's "Become AI fluent" group, and both courses are marked beta. The one for scientists spans 40 lessons in 3 hr and shows no quiz or completion badge; it is "AI Fluency for Scientists (beta)". The one on teams takes 45 min over 5 lessons, with one quiz and a completion badge; it is "Building effective human-agent teams (beta)".